`{"type": "tool_use", ...}` printed literally inside a text bubble is one of three signs, in the Transcripts tab of the claude-api skill's full eval viewer, that the eval runner's trace writer is emitting the wrong format. The other two are a conversation shown as one giant blob and turns that are missing. Correct the trace writer, then rebuild the report. To lint the traces without rendering anything, run:

```bash
build-report.mjs <flow> --check
```